**Q: If I list two Claude Code hooks one after the other, the first finishes before the second starts, so I can save state in one and read it in the next. True?**

No. Hooks run in parallel, and the plugin-dev plugin's hook-development advanced reference (`anthropics/claude-plugins-official`) names assuming hook order as a common pitfall. A design in which one hook saves state and another reads it can fail for that reason. The same reference does show hooks sharing state through temporary files, but it says this works only for sequential hook events, such as PreToolUse then PostToolUse, and not for parallel hooks. Its warning reads:

```bash
# BAD: Assumes hooks run in specific order
# Hook 1 saves state, Hook 2 reads it
# This can fail because hooks run in parallel!
```